Two spellings work for the ID key of a request when the Claude API PHP SDK creates a Message Batch: `customID`, with both letters of ID capitalized, and the snake_case `custom_id`. A third spelling, `customId`, looks similar but is sent exactly as typed, which leaves the outgoing request without a `custom_id`.

```php
$batch = $client->messages->batches->create(requests: [
    ['customID'  => 'req-1', 'params' => [...]],  // works
    ['custom_id' => 'req-2', 'params' => [...]],  // works
    // ['customId' => 'req-3', 'params' => [...]],  // request has no custom_id
]);
```